**A Vertex AI or Bedrock capture has no replay script**

An engineer logs ten conversations from an agent running Claude on Google Cloud Vertex AI and wants to learn which ones lose reasoning after a history edit. The account's own client has to send those requests, and the engineer reads `input_transformations` in the responses to see dropped thinking blocks. The same applies to Amazon Bedrock. Anthropic's Python replay tool for the preserved-thinking check, `drop_block_probe.py`, works only first-party and accepts captures from neither platform.